Second-hand bicycle listings are the territory of a bargain-spotting agent on `claude-sonnet-5-6`. Its page reader hands back plain visible text, so Claude has no way to point at a particular search box except by pixel position.

With the browser use tool (`browser_toolset_20260801`), the output of `read_page` and `find` puts a reference tag on every element:

```text
textbox "Search docs" [ref_3]
button "Search" [ref_4]
```

Once the application's executor, the code that runs browser calls, returns lines like these, Claude can send `{"type": "ref", "ref": "ref_4"}` as the target of a later click, `hover`, `scroll_to`, `form_input`, or `file_upload` call. A reference has a second use: passed as the `ref` parameter of `read_page`, it limits the read to that element's subtree, such as a single listing card. `file_upload` is an optional member and stays disabled unless the task needs it.